**Q:** In our tutoring chat, one question out of twenty deserves real deliberation. I figured I'd have to swap system prompts for that turn. True?

**A:** No swap is needed. To steer Claude's adaptive thinking for a single turn, add a sentence at the end of that user message. On a supported model such as Claude Opus 5.6, `Please think hard before responding.` asks for more reasoning, and `Answer directly without deliberating.` asks for less. The cached prompt stays as it is.

```python
messages=[{"role": "user", "content": "Prove that the square root of 2 is irrational. Please think hard before responding."}]
```

Be careful with the direct-answer line on Claude Sonnet 5.6, where asking for a direct answer can cause mistakes in multistep calculations.